**`block.type` and block attributes (Anthropic Python SDK)**

`block.type` identifies each entry in `response.content`, the list of content blocks in a Claude Messages API response. The type determines which attributes to read. A `thinking` block has `block.thinking` and `block.signature`. A `text` block has `block.text`. A `tool_use` block, which is Claude's request to call a tool, has `block.name`, `block.input` and `block.id`.

```python
for block in response.content:
    if block.type == "thinking":
        print(block.thinking, block.signature)
    elif block.type == "text":
        print(block.text)
    elif block.type == "tool_use":
        print(block.name, block.input, block.id)
```